**Update Project Tags with archived keys and values**

Update Project Tags (`POST /projects/{claude_project_id}/tags`, beta, Claude Admin API) handles archived items according to what the project holds already. A value that the project has can be sent again: the request changes nothing and always succeeds, whether the value or its tag key is archived. An archived value can't go on a project that lacks it. An archived tag key takes no new value on a project, and values can't be added to its list.